**Q: Can I manage a Claude skill with Terraform? I spotted something called `anthropic_beta_skill` and don't know what it does.**

Yes. The Anthropic Terraform provider (GitHub repository anthropics/terraform-provider-anthropic) includes a resource named `anthropic_beta_skill`, which manages a Claude skill. A skill is a directory of files with a `SKILL.md` at its root, and the resource declares those files in your Terraform configuration.

`anthropic_beta_skill` is the beta version of the provider's `anthropic_skill` resource. The provider as a whole is in public beta, and Anthropic warns that breaking changes may require updates to your configuration. A minimal skill looks like this:

```terraform
resource "anthropic_beta_skill" "example_beta_skill" {
  file {
    path    = "sql-style/SKILL.md"
    content = <<-EOT
      ---
      name: sql-style
      description: Write SQL that follows the team's house style.
      ---

      Lowercase keywords, one clause per line, CTEs over nested subqueries.
    EOT
  }
}
```